In the password vault of a hotel-concierge software company there is a Console Admin API key, and the new platform engineer reaches for it to tell Anthropic where retained Claude data should be stored on Google Cloud. It is the wrong credential for that job.

Buckets and encryption keys for Enterprise Frontier Safeguards (EFS), which is in beta, are saved through the Admin API, but a Console Admin API key can't save them. These calls need an admin access token from the `ant` CLI. After `unset ANTHROPIC_API_KEY` and `ant auth login --profile admin --admin`, the engineer exports it:

```bash
export ANTHROPIC_AUTH_TOKEN=$(ant auth print-credentials \
  --profile admin --access-token)
```

That token is short-lived. When a call comes back with a 401 error, running the `export` command again is the fix.